**How do I switch a workspace to a different encryption key?**

We're moving from Azure Key Vault to AWS KMS. Can I just pick the new key for our existing Claude Platform workspace?

**Answer:** You can't, because attaching a customer-managed key (CMEK) to a workspace is permanent: it can't be detached or swapped. Create a new workspace with the new key and move your traffic to it. After creating and registering the AWS KMS key, an Organization Admin opens the Data retention page in the Claude Console, selects the new workspace, chooses the key under **Encryption key**, and saves. Attach it before the workspace serves traffic, since a key can take up to a day to take effect on one that already does. CMEK access comes through Enterprise Frontier Safeguards (beta) or Enterprise Data Controls.